**Listing, reading and deleting projects**

To see project metadata in order of creation, earliest first by `created_at`, a caller of Anthropic's Compliance API sends `GET /v1/compliance/apps/projects`, which also accepts filtering and is named List projects. Working with a single project means adding its `project_id`: `GET /v1/compliance/apps/projects/{project_id}` (Get project details) supplies detailed information, while `DELETE /v1/compliance/apps/projects/{project_id}` (Delete project) removes that project for compliance purposes.